**Upgrading to Claude Fable 5.2 next sprint. Our code rebuilds the system prompt each turn and sets nothing special for thinking. What should I expect?**

Expect 400 errors once the rebuilt prompt differs from the one that earlier thinking blocks were produced under. Claude Fable 5.2 has preserved thinking and runs the prefix check, which compares the content before each block you send back. With the beta setting `prefix_mismatch_behavior` unset, a failed check returns a 400 error on Claude Fable 5.2, Claude Mythos 5.2, Claude Mythos 5.1, Claude Opus 5.6, and Claude Sonnet 5.6. Message Batches API items are the exception: with the setting unset they get no error, and the API can drop the failing blocks.